Next year's roadmap for a warehouse inventory assistant has a blank line: how long can the product keep calling Claude Opus 5.5? The developer's method so far is a calendar reminder to send a test request each month and see whether it still returns an answer.

A better check is the "Model deprecations" page on Claude Platform. It lists the lifecycle status and retirement commitments for every Claude model, so one visit covers Claude Opus 5.5 and any other model the assistant uses:

https://platform.claude.com/docs/en/about-claude/model-deprecations

Claude Opus 5.5 (`claude-opus-5-5` on the Claude API) was released September 22, 2026, and its status is Active (legacy). Its retirement comes not sooner than September 22, 2027, which is an earliest possible date rather than a scheduled shutdown. The model remains available, although Anthropic advises considering a migration to Claude Opus 5.6, the current Opus model.